**Why Claude might miss content in a Skill's file**

Incomplete information in an Agent Skill can come from how its files link together. If the needed content sits in `details.md`, which is referenced only from `advanced.md`, which is itself referenced from the main `SKILL.md` file, Claude might preview it instead of reading it whole:

```bash
head -100
```

Material beyond such a preview can go unseen. The chain `SKILL.md` → `advanced.md` → `details.md` is an example of deeply nested references, a structure that Skill authors should avoid.